A request that sets a plugin marketplace's default installation setting through the Plugins API (Claude API, Claude Enterprise organizations only) can go out without a beta header, provided that it carries `anthropic-version`. That version header becomes mandatory on the Update Plugin Marketplace endpoint whenever the beta header is absent. The optional beta header, which the endpoint still accepts when it is sent, is `anthropic-beta: ce-plugins-2026-09-01`.